# True or false: five statements about tool search in the Claude API

The tool search tool lets Claude search a catalog of tools and load only what it needs, and tools marked `defer_loading: true` stay out of context until found. It runs on Claude 4.5 and later models. Judge each statement before reading the answer.

**1. Every tool call in a response needs a `tool_result`.**
False. A `tool_use` block, with an ID like `toolu_01XYZ789`, calls a discovered tool, so you run it and return a `tool_result` as in standard tool use. A `server_tool_use` block, with an ID like `srvtoolu_01ABC123`, is the search itself. Anthropic's servers have already run it, and it must never receive a `tool_result`.

**2. With `tool_search_tool_regex_20251119`, the pattern `"weather"` finds a tool described as "Weather lookup".**
True. Regex matching is case-insensitive and covers descriptions as well as names.

**3. Deferring every tool except the search tool is the recommended layout.**
False. Leave the 3–5 most frequently used tools without `defer_loading`. They load into context immediately, and Claude can call them with no search first.

**4. The browser use toolset is deferred by adding `defer_loading` to its `browser_toolset_20260801` entry.**
False. A request with the field at the entry level is rejected, and the same holds for the computer use toolset, `computer_toolset_20260801`. The setting goes on each member tool inside the entry's `configs` object.

**5. On Claude 5.5 and earlier models, combining `defer_loading` with strict mode makes the API recompile the strict mode grammar.**
False. On those models the grammar builds from the full list of tools, so deferral triggers no recompilation. The statement is limited to Claude 5.5 and earlier.